Questions, hints and response pathways for reading instruction can be generated by Claude, and this creation of instructional content is one of three uses listed in an Anthropic customer case study. Another is analyzing texts so that particular comprehension skills are paired with suitable passages. A third is producing dialogues that question students about passages they have read, centered on skills aligned with educational and state standards. Together these are the ways Amira Learning applies Claude to reading comprehension in Amira.